An operator who finds the Claude apps gateway's operational log too noisy, or too sparse for troubleshooting, can change its verbosity without losing the audit trail. The gateway writes two streams to stderr: operational lines about boot, warnings, and upstream errors, and JSON audit events. Only the first stream has a level, which starts at `info` and can be moved to `debug`, `warn`, or `error`. Audit events keep coming whichever of the four is chosen. The level is set through the `CLAUDE_GATEWAY_LOG_LEVEL` environment variable.

```bash
export CLAUDE_GATEWAY_LOG_LEVEL=error
```